`claude_code.auth` is the OpenTelemetry event that Claude Code logs when `/login` or `/logout` completes. Its `action` attribute is `"login"` or `"logout"`, `success` is `"true"` or `"false"`, and `auth_method` names the authentication method, such as `"oauth"`. When the action fails, `error_category` gives a categorical error kind. If the failure was an HTTP error, `status_code` holds the HTTP status code as a string. The event never includes the raw error message.